**The token is mounted in my pod. How does the Anthropic SDK find it and know which federation rule to use?**

Through environment variables on the container. For Claude API Workload Identity Federation on Kubernetes, set these:

```yaml
env:
  - name: ANTHROPIC_IDENTITY_TOKEN_FILE
    value: /var/run/secrets/anthropic.com/token
  - name: ANTHROPIC_FEDERATION_RULE_ID
    value: fdrl_...
  - name: ANTHROPIC_ORGANIZATION_ID
    value: 00000000-0000-0000-0000-000000000000
  - name: ANTHROPIC_SERVICE_ACCOUNT_ID
    value: svac_...
  - name: ANTHROPIC_WORKSPACE_ID
    value: wrkspc_...
```

`ANTHROPIC_IDENTITY_TOKEN_FILE` points to the projected service account token. The rule ID starts with `fdrl_`, the organization ID is a UUID, the Anthropic service account ID starts with `svac_`, and the workspace ID starts with `wrkspc_`. `ANTHROPIC_WORKSPACE_ID` is required when the rule covers multiple workspaces. With these in place, the Python SDK's `anthropic.Anthropic()` reads them from the pod's environment.